**Q: I saw something called Statsig in the Claude marketplace. What is it for?**

The Statsig plugin on the Claude marketplace is a connector that links Claude to a Statsig project. Once it is added, you can explore experiments, inspect feature flags, and manage the project's configuration from inside Claude. The connector works through the Statsig project access that you authorize when you sign in, so what Claude can see or change in the project depends on that authorization and on the project's own permissions.